# The single-cell-rna-qc Skill: An Overview

The Bio-Research plugin in Anthropic's GitHub repository anthropics/knowledge-work-plugins includes a skill named single-cell-rna-qc. It automates quality control (QC) of single-cell RNA-seq data according to scverse best practices, combining MAD-based filtering, a way of detecting outlier cells, with comprehensive visualizations. The skill applies when a user asks for QC, wants low-quality cells filtered out or data quality assessed, needs QC metrics or plots, requests MAD-based outlier detection, or wants to follow scverse/scanpy best practices.

Two kinds of file can serve as input. An `.h5ad` file holds data in AnnData format, as produced by scanpy and Python workflows. An `.h5` file is output from 10X Genomics Cell Ranger.

The skill provides two routes through QC. Approach 1 is a complete pipeline contained in the script `scripts/qc_analysis.py`. Approach 2 is a set of modular building blocks, the functions in `scripts/qc_core.py` and `scripts/qc_plotting.py`. Claude is instructed to default to Approach 1 and to depart from it only if the user has specific custom requirements or explicitly asks for non-standard filtering logic.

The complete pipeline works through four steps in order:

1. **Metrics.** It calculates count depth, gene detection, and mitochondrial, ribosomal and hemoglobin content.
2. **Cell filtering.** It performs permissive outlier detection with MAD thresholds on counts, genes and MT% (mitochondrial percentage).
3. **Gene filtering.** It removes genes that are detected in few cells.
4. **Visualization.** It produces before and after plots with the thresholds overlaid.